After ten minutes of clicking through the Claude Console, a developer at a warehouse-robotics company still can't find where to request zero data retention for Claude's most capable models.

The offering is Enterprise Frontier Safeguards (EFS), in beta, and the place to look is the Programs page at `https://platform.claude.com/settings/programs`. Access takes three steps:

1. If **Enterprise Frontier Safeguards** doesn't appear on the Programs page, apply for it.
2. When Anthropic has confirmed that the organization is eligible, an Organization Admin accepts the terms from that same page.
3. Follow the EFS setup guide for the platform in use.

Two platforms take a different route. For Claude Models on Google Cloud (Google managed), access comes through the organization's Anthropic account team. For Amazon Bedrock, it comes through AWS. A robotics team calling Claude on Bedrock would therefore go to AWS.